# Memo to the platform lead: blind spots in our Anthropic alerts

**Subject:** What organization webhooks (beta, Claude API) may fail to tell us

We subscribed to the events for our customer-managed encryption keys (CMEK) and our customer-owned storage buckets. Four gaps need an owner.

**1. The endpoint can go dark along with a key.** If our default workspace's encryption key encrypts the endpoint's name, description, or signing secret, a failure of that key might cost us every event until it works again. That includes the `external_key.failed` event about that same key.

**2. Widespread failures can be silent.** When keys at several organizations start to fail at about the same time, the cause might be Anthropic or a cloud provider. We might then miss `external_key.failed`, `external_key.recovered` and the emails.

**3. Email is helpful but partial.** Anthropic usually emails members who can manage encryption keys, such as the `admin` role, when a key or bucket fails or recovers. Bucket emails don't depend on having a key. A key failure email names workspaces that our key management service recently refused, and it might leave some out.

**4. One bucket is outside reliable coverage.** The `external_storage.*` events come from a daily check of buckets that a workspace uses for Sealed Safety Data and of buckets in the `draining` status, which workspaces have stopped using. Our bucket that receives only Transcripts and Safety Cases shouldn't depend on these events.

**Proposed work for key monitoring:** raise alerts on the Messages API errors `cmek_key_disabled`, `cmek_key_network_blocked` and `cmek_key_unreachable`, and schedule a regular catch-up on missed events.